**When does a busy or idle Claude Code session see a message?**

A session that is partway through a turn picks up text from another session in the gap between tool calls. A session with no turn running does not leave the text waiting for your next prompt, because Claude Code begins a new turn with it. Both behaviors describe message delivery in cross-session messaging, which Claude Code supports from v2.1.224 on macOS and Linux and from v2.1.234 on native Windows.